**Shutting down scheduled Sentry triage and starting clean**

Ending the cron schedule of Anthropic's Sentry triage quickstart requires an explicit step, since otherwise the schedule keeps running. That step archives the deployment along with every resource recorded in `claude-lock.json`, including the credential held in the vault, strips the deployment ID out of `.env`, and deletes the lockfile. A later `./agents/setup.sh` and `deploy.py` then begin anew. A partial failure is handled by fixing what went wrong and repeating the command, which is:

```bash
uv run python teardown.py
```